**Runbook: putting a monthly cost guardrail on a Claude API organization**

Each of the Start, Build, and Scale usage tiers has a monthly spend cap, the most an organization can spend on the Claude API in a calendar month. An administrator who wants spending to stop earlier can add a lower limit.

1. Confirm the tier and current limits on the Rate limits page of the Claude Console (`platform.claude.com/spending/rate-limits`). Scripts that need to read limits, or set workspace limits, use the Rate Limits API.
2. Open Spend limits in the Claude Console (`platform.claude.com/spending/spend-limits`).
3. Find the organization's **Monthly spend limit** and click **Adjust limit** or **Set limit** beside it.
4. Type the new amount. It can't be higher than the current tier's cap, so a Build organization, capped at $1,000 USD, could choose $600 but not $1,200.

Tell the application teams what to expect when the guardrail trips. Requests fail with HTTP 400 and the error type `invalid_request_error`. For an organization limit, the message opens with `You have reached your specified API usage limits`. For a workspace limit, it opens with `You have reached your specified workspace API usage limits`. Both messages say when access resumes, and the administrator can bring service back earlier by raising or removing the limit.

Record one exception in the on-call notes. The Claude Code workspace has its limits checked separately, so a Claude Code request that goes over that workspace's limit can come back as a 429 with a `retry-after` header rather than the 400 described above.